**Q: Can archiving a Claude Platform MCP tunnel be scripted for incidents, or is it Console clicks only? And what does archiving change?**

It can go either way during an incident. The Claude Console has an **MCP tunnels** list from which you archive the tunnel, and the breach-response procedure also permits archiving over the API.

Two things change once a tunnel is archived: its tunnel token is invalidated, and its domain is detached.

Archiving is not only an emergency move. It appears in breach response, after the tunnel stack is stopped and the upstream MCP servers are detached, and again in routine teardown, where you archive from the Console list between stopping the stack and deleting stored credentials. MCP tunnels on Claude Platform are in research preview, and Claude Enterprise has its own steps for these tasks.